**Q: Claude Code plan files: can they live in the repo?**

Yes. The `plansDirectory` key controls where plan files go, and giving it the path `./plans` keeps them inside the repository. Add it to `.claude/settings.json` at the top of the repo:

```json
{
  "plansDirectory": "./plans"
}
```

That file is the team's shared Claude Code settings file, so once you commit it, everyone who clones the repository gets the key along with the team's permissions, hooks, and plugin marketplace. If the file already has other keys, place `plansDirectory` beside them at the top level, and leave out comments, which Claude Code doesn't accept in a settings file.